When an expected document or thread is absent from an answer in the "Ask Your Org" project, the service may not be connected, the sign-in may have failed, or the user may lack access to that content where it is stored. Tightening the request with keywords, a date range or a named tool is the follow-up. For a tool that has stopped responding altogether, disconnecting it and connecting it again is worth a try, and its authentication status is visible under Settings > Connectors. Both fixes are for Claude enterprise search on Team and Enterprise plans.